A freelancer maintains a wedding-seating planner that uses Claude and manages its dependencies with Poetry. He wants the new major release of the client library, and his first idea is to paste in a requirement line from a friend's project that is written in a different style.

Moving to the `anthropic` Python SDK 1.x, which needs Python 3.10 or newer, means rewriting the requirement in the style that the file already uses:

| Existing style | Requirement for 1.x |
|---|---|
| Range | `anthropic>=1,<2` |
| Compatible release | `anthropic~=1.0`, or `^1.0` in Poetry |
| Exact pin | `anthropic==<latest 1.x>` |

His Poetry project therefore gets `^1.0`. For an exact pin, `pip index versions anthropic` shows the newest published 1.x release.

The lockfile is then regenerated with the project's own tool. Here that is `poetry lock`; other projects run `uv lock`, `pip-compile` or `pipenv lock`.